Proof that Sealed Safety Data lands in your own Google Cloud Storage bucket comes from listing objects after some test requests. For the Enterprise Frontier Safeguards (EFS) beta on Claude Platform, take `bucket_name` and `organization_id` from your setup's apply command and look under `safeguards-data/slab/`. With example values, the listing is:

```bash
gcloud storage ls gs://acme-claude-retention/8a3f2c1e-5b7d-4e9a-a1c6-2f4e8d0b7c35/safeguards-data/slab/
```

Your Anthropic account team is the next stop when the output remains "One or more URLs matched no objects."